**The drafts from Claude in Outlook come out stiffer than I write now. How do I change what it learned?**

Claude for Outlook bases your drafts on a style guide written from your recent sent mail, and there are three ways to update it:

1. Select "Learn my writing style" again under Writing style in Settings.
2. Edit the guide yourself in Settings.
3. Tell Claude in chat how drafts should sound.

With the chat route, Claude displays the change to the guide in a card and saves it only if you allow it. Claude suggests such changes while "Let Claude suggest improvements" is turned on, a setting found under Instructions in Settings.